**Does every lawyer on our team have to build their own copy of our Claude review Project? And what happens when we change a standard?**

Not if you're on a Claude Team or Enterprise plan. On those plans you can share the Project, and colleagues get the same setup. Everyone then reviews against identical standards, with no need for each person to configure an approach of their own. When a standard changes, you update the Project's knowledge base once, and the change propagates to all users of the shared Project.